Managing telemetry destinations from the command line requires an admin sign-in, because API keys, including Admin API keys, cannot add, change or delete them. Anthropic's Claude changelog entry of December 16, 2026 points to the ant CLI for this route. A person with the admin role logs in with the `--admin` flag and the profile name `otel-setup`:

```
ant auth login --admin --profile otel-setup
```

That admin sign-in to the ant CLI replaces the Console API key as a way to create, edit or remove a destination.